# Timeline of one reviewed itinerary in the road trip planner quickstart

This sequence follows a single request through the road trip planner, a Claude Managed Agents app in anthropics/claude-quickstarts whose planner is configured with `claude-sonnet-5` and whose reviewer runs `claude-opus-5`. The steps are those its README describes.

1. **The request.** A user types "Plan a 5 day road trip split between Zion and Bryce Canyon for the first week of October."
2. **Reasoning begins.** The status line flips to "thinking...". That signal is the `agent.thinking` preview, since the buffered event arrives only once thinking has ended.
3. **Research.** The planner looks up the parks with `/parks?q=...` and builds on the API results. It allows itself five sandbox `curl` calls per question, each aimed at an allowed host and authenticated with a key it cannot read.
4. **The decision to review.** Nobody asks for a review. The multiagent roster, the list of agents the planner may call on, grants the ability, and the planner's system prompt decides: a new day-by-day itinerary is reviewed, a quick factual answer is not. The send is neither a tool call nor an app request, and thread events are its only trace.
5. **The exchange.** The status reads "waiting on Plan reviewer...". The chat shows a "to Plan reviewer" chip and then a "from Plan reviewer" chip. The rail lists `session.thread_created`, both `agent.thread_message_*` events with their full text, and the thread's status events as it goes idle.
6. **The answer.** If the critique raised something the planner could not verify from the APIs, the final reply ends with a "Reviewer flagged" line.
7. **A reload.** The exchange is still there, because agent-to-agent messages are persisted events. The thread lives inside the session and cross-posts its lifecycle events to the stream the page already holds open, with no queue, webhook or second session.